**`path is a file; skills entries must be directories containing SKILL.md`**

This Claude Code message reports a mistake in a plugin's manifest, `plugin.json`:

```text
path is a file; skills entries must be directories containing SKILL.md
```

It means that a `skills` entry points at a `SKILL.md` file itself. Each skill in a plugin is a directory that contains `SKILL.md`, so the entry has to name that directory. Changing the entry from the file's path to the path of the directory that holds the file addresses what the message reports.